**So Claude just writes suggestions for my Webflow site and I paste them in myself, right?**

No, the connection goes further than copy and paste. Webflow has an MCP server, and Claude works with it, which lets Claude operate directly in your Webflow site. Webflow's listing on the Claude Marketplace describes the result this way: you can build, manage, and optimize sites "with context, control, and governance." That description is the listing's own claim about what the Claude and Webflow pairing provides.